Ahead of hitting an admin-set monthly cap on Claude Tag (the Claude app in Slack), people may get advance notice, and its wording shows which cap is filling up. "Heads up — this channel has used N% of its monthly Claude Tag spend limit." points to a limit on that channel, while "Heads up — your organization has used N% of its monthly Claude Tag spend limit." points to the organization-wide one. Claude can post this heads-up while usage is still under the limit.